**Stopping a running task and asking something else (Python Agent SDK)**

Switching from a long-running task to a new request in the Python Agent SDK happens in a fixed order. Signal the stop, read off whatever the stopped task produced through its `ResultMessage`, send the replacement query, and collect the new answer in a fresh loop. The stop signal is `ClaudeSDKClient.interrupt()`, and both reads use `receive_response()`.

```python
# Inside an async with ClaudeSDKClient() as client: block,
# after await client.query(...) started the task
await client.interrupt()

async for message in client.receive_response():
    print(message)  # messages from the interrupted task

await client.query("Just say hello instead")

async for message in client.receive_response():
    print(message)  # messages for the new query
```